# Memo to a purchasing team: buying Claude API access through AWS Marketplace

**Request.** Engineering wants the Claude API with the charges handled through AWS Marketplace. The product that fits is Claude Platform on AWS.

**Avoid the look-alike.** Claude Enterprise can also be procured through AWS Marketplace, but it does not fill this request. It is a claude.ai plan for the Claude chat product, not an API platform. It is managed at claude.ai, and it has different account and migration behavior.

**How each Claude product is billed and managed.**

| Product | Billing | Managed in |
| --- | --- | --- |
| Claude Platform on AWS (Claude API platform) | AWS Marketplace | Claude Console and AWS Console |
| Claude in Amazon Bedrock (AWS-native service) | AWS service usage | Amazon Bedrock console |
| Claude Enterprise (claude.ai plan) | Procured through AWS Marketplace | claude.ai |
| Direct Anthropic accounts (first-party Claude API and claude.ai plans) | Anthropic | Claude Console and claude.ai |

**What the purchase is.** Claude Platform on AWS is a commercial integration for billing and access. Billing runs through AWS Marketplace, and AWS also provides authentication (SigV4 or API key) and IAM-based access control. The operator of the service is Anthropic, and the models run on infrastructure that Anthropic manages.

**Whose terms apply.** Customers who use Claude through Claude Platform on AWS are subject to Anthropic's data use terms. Anthropic is the data processor for inference inputs and outputs, which are what an application sends to the model and what the model returns. AWS processes billing and identity metadata under the marketplace model.